**Additive migrations in the email-agent demo**

Database migrations in the email-agent demo of the anthropics/claude-agent-sdk-demos repository are additive, which means that they don't delete data. A migration is an SQL file that evolves the schema of the email database. `add-imap-uid.sql` illustrates the pattern: it adds an `imap_uid` column to the `emails` table, and the emails already stored remain in place with `NULL` in the new column.